**Is "failed: true" enough detail?**

*Quick schema check for my Claude app eval. Failed attempts get a boolean and a score of 0. Good enough?*

No, each failed attempt also needs a failure class, a label for why it failed. There are four:

- refusal
- harness-or-serving error
- timeout
- genuine failure

A boolean and a zero collapse all four into one value. The score column has no way to show the cause, and the causes need different handling. A refusal is a graded outcome, with its class kept in `grade` or the row's `meta`. A harness failure can go to an errors sidecar and must stay out of `results.jsonl`. A case that hit the wall-clock ceiling is recorded as a timeout and not as a zero.